`CallWithBearerToken` is the IAM action on Claude Platform on AWS that lets a principal authenticate with an API key. It is route-less, meaning no API route maps to it, and it does not bind to a workspace ARN. A workspace-scoped policy therefore needs this extra statement, unless the role uses AWS SigV4 only:

```json
{
  "Effect": "Allow",
  "Action": "aws-external-anthropic:CallWithBearerToken",
  "Resource": "*"
}
```